Before uploading a custom skill to Claude, look over the folder and the ZIP file you packaged it in. The folder needs the same name as the skill, and the required `skill.md` file has to be present. Neither the name nor the description may hold invalid characters, and the ZIP has to stay within size limits. Missing any of these four is a common reason for upload errors.